**Q: Say I ask Claude for Manufacturing to close an NCR on a day when it can't get to the quality dashboard. What am I supposed to hear back?**

You should be told that the close was "not recorded" and that the register was not updated. Normally, when a user asks to close an NCR (nonconformance write-up), the skill sets that row in the Quality Register to `closed`, notes who said so and when, and republishes. If the register is unavailable in that run, none of this can happen. The Claude for Manufacturing live-dashboard rules tell the skill to state both points, the unrecorded close and the unchanged register, and never to report the NCR as closed.